**I've got a long system prompt marked for caching and a "brief replies" toggle in my UI. How do the two fit together in one Python call to Claude?**

Leave the cached prompt unchanged in `system`, and send the toggle as a mid-conversation system message, a `system`-role entry appended to `messages` after the user turn. In the Anthropic Python SDK:

```python
response = client.messages.create(
    model=MODEL_ID,  # must support mid-conversation system messages
    max_tokens=16000,
    system=[{"type": "text", "text": STABLE_SYSTEM, "cache_control": {"type": "ephemeral"}}],
    messages=history + [
        {"role": "user", "content": user_message},
        {"role": "system", "content": "Terse mode enabled - keep responses under 40 words."},
    ],
)
```

`STABLE_SYSTEM` is your fixed prompt, `history` holds the earlier turns, and `user_message` is the new input. The cached prefix is preserved, and no beta header is needed. The system entry must be last or be followed by an `assistant` turn. Models without support return a 400.